A freshly initialized Claude skill contains a SKILL.md template, already carrying proper frontmatter and TODO placeholders, along with three example folders named `scripts/`, `references/` and `assets/`. Each folder holds example files that the author may customize or delete. The whole skill directory is created at the path the author specifies with `--path`:

```bash
scripts/init_skill.py <skill-name> --path <output-directory>
```

According to the plugin-dev plugin's skill-creator guide in anthropics/claude-plugins-official, this scaffold is the output of `init_skill.py`.